**Gradient backgrounds, transcoding docs and optimization on upload**

Having images optimized automatically as they are uploaded is a task a user can ask Claude to arrange by setting up a Mediaflow, an automated media workflow. A user can also ask Claude to swap a hero image's background for a gradient, or to show Cloudinary's docs on video transcoding options. These three tasks are among the example requests in the claude.com listing for the Cloudinary plugin.